Every time a language school adds a new kind of quiz, the first generated quiz of that kind comes back noticeably later than the ones after it. The app uses Claude Haiku 4.5 and gives each quiz type its own JSON layout, and the developer suspects a flaky network.

The delay comes from structured outputs, the Claude API feature that makes a response follow a JSON schema. On Claude Mythos Preview and models numbered 5.5 or lower, including Claude Haiku 4.5, the API compiles each schema into a grammar. The first request with a particular schema waits for that compilation. The compiled grammar is then cached, so later requests with the same schema are much faster. A new quiz type brings a new schema, which explains one slower request per type. The cache lasts 24 hours from the grammar's last use.